# What the customer sees and what the agent sees in /draft-response

The `/draft-response` skill of Anthropic's customer-support plugin serves two audiences: the customer who will receive the message and the support agent who asked for it. Comparing the parts of its output shows which is aimed at whom.

| Part | Purpose | Contents |
|---|---|---|
| Header | Labels the draft | To, Re, Channel (Email / Ticket / Chat), Tone (Empathetic / Professional / Technical / Celebratory / Candid) |
| Draft response text | Written for the customer | The message itself, placed under the header |
| "Notes for You (internal — do not send)" | Written for the agent only | Why this approach, things to verify, risk factors, follow-up needed, escalation note |

In the internal notes, the things to verify are facts or commitments to confirm before sending, the follow-up covers actions to take after sending, and the escalation note applies if someone else should review the response first.

Several of the checks that Claude is told to run before presenting a draft concern what goes out to the customer. The draft must make no commitments beyond what is authorized and must contain no product roadmap details that shouldn't be shared externally. Claude also verifies that the tone matches the situation and relationship, that references to previous conversations are accurate, and that next steps and ownership are clear.

The offers that come after the draft are addressed to the agent. Claude is told to propose adjusting the tone, adding or removing specific points, making the text shorter or longer, or drafting a version for a different stakeholder. It also offers two further documents: the internal escalation note, and a follow-up message to send after a number of days without a response.